An IT administrator gets a request from a support agent who wants to link the company's Scribe account to Claude. Before approving it, he has two questions: how does the sign-in work, and would Claude be able to see material from teams the agent cannot open herself?

Scribe MCP, the Claude marketplace listing that connects Scribe to Claude, addresses both. Authentication uses OAuth, and the connection respects the user's existing Scribe permissions. The listing puts the limit this way: "Claude only sees the teams, documents, and workflows visible to you." For the support agent, that means Claude's view through Scribe MCP is bounded by her own. A team, document or workflow that is not visible to her in Scribe is not visible to Claude through her connection either.